Set up, pilot, scale: those are the three phases Anthropic proposes for rolling out Claude across a sales team. The plan also takes the use cases most often run by revenue teams and maps them to roles. Revenue leaders can find it in "Building an AI-native revenue organization," the guide Anthropic released on September 15, 2026.